**Runner concurrency in eval hill-climbing**

Runner concurrency, the number of eval cases in flight at once, should stay maxed out up to the rate limit in the `/claude-api hillclimb` loop, because the loop's cadence is gated on how fast each pass finishes. One condition applies: retries must back off with jitter. In a shared-quota environment, maximum concurrency combined with a hot retry loop converts someone else's traffic burst into zero scores for the Claude-powered app under test.